A researcher who asked Anthropic about free API credits before July 2024 can try again, and so can one whose first application was sent a significant time ago. The way to do so is a fresh submission at https://forms.gle/pZYC8f6qYqSKvRWn9 that includes any updated details about the research. July 2024 matters because Anthropic substantially revised the External Researcher Access Program, its credit program for AI safety and alignment researchers, in that month.